# What the Plugins API does with an upload

The Plugins API lets a Claude Enterprise organization publish plugins and new plugin versions with an Enterprise Admin API key. It is not available to Claude Console organizations or to organizations with HIPAA readiness enabled. An upload is either one archive or a set of individual files, and it carries a manifest at `.claude-plugin/plugin.json`.

**The manifest can gain values.** A `SKILL.md` at the top level of the upload adds to the manifest when its frontmatter declares plugin components under a manifest key, such as `commands` or `mcpServers`. The server then merges those keys into the manifest, together with the frontmatter's `description`, `version`, and `license`. The `hooks` key is the exception, because hooks stay with the skill. Wherever both files set a value, `plugin.json` wins.

**Two of those values are shortened.** The frontmatter's `name` becomes the manifest's `displayName`, cut to its first 64 characters. A `description` that the manifest takes from that `SKILL.md` is cut to its first 500 characters.

**Repetitive content is refused.** The content scan refuses a version whose files together unpack to more than 50 times the size of the archive that Anthropic stores for it. Anthropic can change that limit. While content scanning is on, such an upload returns `400`, and the `message` says that the files are too repetitive. The repetitive file is often a log or a data file, and the fix is to remove or shorten it.

**Size and conflicts have their own statuses.** An upload whose request body is over 200 MB returns `413`; for marketplace validation, which checks marketplace content before you connect it, the limit is 32 MB. A `409` means that a name is taken, that a version's `content_scan` reads `processing`, or that a conflicting upload is in progress.